The Renewal Watcher template in anthropics/claude-for-legal is deployed by exporting environment variables and running a script. `ANTHROPIC_API_KEY`, `IRONCLAD_MCP_URL` and `GDRIVE_MCP_URL` are exported first. `IMANAGE_MCP_URL` and `DOCUSIGN_MCP_URL` are optional, and those connectors have to be enabled in the manifest if signed agreements live there.

```bash
export ANTHROPIC_API_KEY=sk-ant-...
export IRONCLAD_MCP_URL=...
export GDRIVE_MCP_URL=...
# Optional — enable in the manifest if your signed agreements live here
export IMANAGE_MCP_URL=...
export DOCUSIGN_MCP_URL=...
../../scripts/deploy-managed-agent.sh renewal-watcher
```